**Q: We run a bug-triage agent on Claude Managed Agents, and every session handles a different ticket. I've been rewriting the system prompt with the ticket text each time. Is there a better way?**

Send the ticket as a user message instead. Claude Managed Agents (beta) keeps the two roles apart: the agent's `system` field holds the system prompt, which defines behavior and persona, while user messages should describe the work to be done. Something like "You are a careful bug triager" belongs in `system` and stays the same across sessions. "Triage this crash report" and the ticket's contents go in the user message, which changes each time.